The merchant agent, which Claude for commerce provides for the people running a store, can explain how the business is doing. Its explanations cover why a metric moved, which segment drove the change, and pace against a comparable period. The open-source blueprint also offers an optional analysis delegate for this work. The delegate's queries are read-only, and they run under a budget for both time and size.